**How long does self-hosted Claude Managed Agents reuse one agent token? I figured it was one per session, and I'm deciding how to treat token IDs on my MCP server.**

It isn't one per session. The self-hosted server signs a new agent identity token, the short-lived JWT that names the agent, for each tool listing and each tool call. A session that lists tools and then calls three of them involves four tokens.

A fresh token per operation doesn't mean one per HTTP request, though. A single listing or call can take several requests, and they can carry the same token. Your MCP server or gateway should therefore accept a `jti` claim, the token's ID, that it has already seen. Treating each `jti` as single-use would refuse legitimate follow-up requests in the middle of a listing or call.